On ChromeOS and in container-based Linux environments, it is common for `/dev/vhost-vsock` to be absent while `/lib/modules` holds no directory for the running kernel. With both gaps present, the user is told that the kernel lacks the required virtualization support and that adding it by hand isn't possible. That report comes from Cowork, which runs longer agentic tasks in a virtual machine inside the Claude desktop app, whose Linux support is in beta.